**How do I make Claude Desktop connect only to our approved dev boxes over SSH?**

List hostname patterns in the `sshHostAllowlist` key of Claude Code's managed settings on each user's computer:

```json
{
  "sshHostAllowlist": ["*.devboxes.example.com", "bastion.example.com"]
}
```

This example allows `devboxes.example.com`, its subdomains, and `bastion.example.com`. Claude Desktop checks the `hostname` that `ssh -G` prints for a host and refuses the connection if no pattern matches it. The jump hosts that Desktop checks must match a pattern too.

A list set only in server-managed settings can leave Desktop allowing any host while it lacks your organization's settings, so set it on each computer. This applies to Claude account sign-ins; with a third-party provider, the key can turn SSH sessions on.